# Choosing a `crossSessionInbound` value in Claude Code

The `crossSessionInbound` setting decides what a Claude Code session does with incoming messages. It covers messages that your other sessions send with the `SendMessage` tool or through the desktop app, and messages posted to the session's inbox socket, the local endpoint where it receives them.

**Pick `accept`** when every message should reach Claude, for example in a session that collects status from your other work.

**Pick `hold`** when you want to know that messages came in without having Claude read them yet. Claude Code shows a notice for each one and releases the held messages if an `accept` later applies. A session holds at most 100 messages, and beyond that the oldest is dropped.

**Pick `refuse`** when the session should take nothing, since each message is dropped undelivered. A sender's `/list-agents` row for the session can then read `can't receive cross-session messages (off in that session)`, the same text used when messaging isn't available there. With that condition showing, Claude Code refuses the send before it leaves the sender's machine, and the `SendMessage` result starts with `Not sent` and gives the reason. After you fix the cause, a later listing drops the condition and sending works.

## Where to set it

Edit a settings file, or open `/config` and use the row **Messages from your other sessions**, available in v2.1.232 or later. The row saves to your user settings. It is hidden while managed settings or the `--settings` flag sets the key. The shorthand `/config crossSessionInbound=value` is rejected for this key.

## The outbound side

A different setting covers sending. Set `isolatePeerMachines` to require your approval before Claude's messages go beyond this machine.